**Changing how the Slack data analyst bot analyzes data**

To get a different style of analysis from the Claude Cookbook's Slack data analyst bot, replace the system prompt of the Claude Managed Agents agent that the bot wraps. The bot finds its agent through values stored in `.env`, including `ANALYST_AGENT_ID`. The prompt is edited in the companion notebook `data_analyst_agent.ipynb`; running that notebook again produces a new agent and writes the new ID to `.env` for the bot to use.